The maintainer of an open-source library, Dmitri, wanted to spare contributors the confirmation dialog that Claude Code shows before `bypassPermissions` mode, which runs everything without asking. He committed this to the project's `.claude/settings.json`, and contributors still saw the dialog:

```json
{
  "skipDangerousModePermissionPrompt": true
}
```

The project file is the wrong place. Claude Code takes `skipDangerousModePermissionPrompt` from user settings (`~/.claude/settings.json`), local settings (`.claude/settings.local.json`), managed settings, and files passed with `--settings`. An untrusted repository can't skip the dialog for you. Background sessions are narrower and count only user and managed settings.

The key is unset by default, so the dialog appears. Writing `false` is the same as leaving it unset: the dialog appears unless another of these files sets `true`. A `false` in local settings therefore doesn't bring the dialog back when user settings hold `true`.